**Spotting memory activity in a self-hosted session's event stream**

To follow what an agent reads from or saves to memory in a self-hosted Claude Managed Agents session, look at the regular tool events in the event stream. Memories are files in store directories under `/mnt/memory/`, and the agent touches them with its usual `read`, `write`, `edit`, `glob` and `grep` tools. Access is arranged by the SDK worker, `EnvironmentWorker` in Python, TypeScript or Go: store directories go into the file tools' `allowed_roots`, and any store attached as `access: "read_only"` is listed in `read_only_roots`.